**Decision guide: adding a second Google workload to Claude API federation**

A production service on Cloud Run already reaches the Claude API with Workload Identity Federation (WIF), exchanging Google-signed identity tokens under an Anthropic federation rule. Now a staging copy, running as a different Google service account, needs access too. Three options come up.

**Option A: widen the existing rule with a prefix.** Rule this out. In a Google token, `sub` is the opaque numeric unique ID of the service account, and such IDs have no stable prefix that could stand for "our accounts". A `subject_prefix` with a trailing `*` would admit arbitrary service accounts from any Google Cloud project. Never use `subject_prefix` for Google tokens.

**Option B: register another issuer.** This isn't needed. The single `https://accounts.google.com` issuer covers every Google Cloud surface, and workloads are differentiated with rules.

**Option C: create a staging rule under the same issuer.** Choose this one. A separate federation rule per environment lets you revoke staging without affecting production.

To fill in the new rule, fetch the staging account's unique ID:

```bash
gcloud iam service-accounts describe staging-worker@my-project.iam.gserviceaccount.com --format='value(uniqueId)'
```

Copy the complete number into `claims.sub` so that the subject matches exactly. Then lock the rest of the `match` block to the narrowest scope that still fits the workload:

- an exact `sub`, as above;
- a pinned `email` claim, here `staging-worker@my-project.iam.gserviceaccount.com`;
- a pinned `audience`, such as `https://api.anthropic.com`;
- a pinned project, if the workload runs on GKE.

A Cloud Run staging service needs the first three pins. A later move to GKE with `format=full` tokens would add the fourth.